**Tool permissions after a Claude Tag task is allowed**

Tool permissions decide how Claude Tag handles each tool of a personal connector in a Slack channel thread. Personal connectors are tools a member adds to their own claude.ai account, such as a calendar or email. After the member allows a task with **Allow** or **Allow with review**, Claude doesn't ask about every tool it uses. Instead, the permission on each tool (**Always allow**, **Needs approval**, **Always ask** or **Blocked**) determines whether Claude uses that tool, asks first or leaves it alone.